# Batch Transcription in the Zoom Plugin's Scribe Skill

The Zoom plugin for Claude is a partner-built plugin kept in Anthropic's GitHub repository anthropics/knowledge-work-plugins. It helps with planning, building and debugging Zoom integrations. Its scribe skill contains an example titled "Batch Job + Webhook Pipeline", stored at `skills/scribe/examples/batch-webhook-pipeline.md`. The example's advice is to use Zoom Scribe batch mode when stored archives need to be processed asynchronously.

The pipeline has five steps, which the example draws as follows:

```text
submit batch job
  -> receive job_id
  -> poll /jobs or wait for webhook
  -> inspect /jobs/{jobId}/files
  -> ingest transcript outputs
```

Submission comes first. The job is created with a POST request to `https://api.zoom.us/v2/aiservices/scribe/jobs`, sent with two headers, `Authorization: Bearer $TOKEN` and `Content-Type: application/json`. The JSON body holds four objects named `input`, `output`, `config` and `notifications`.

After a `job_id` is received, the third step offers two routes: polling `/jobs` or waiting for a webhook. The webhook route is set up in the submit request itself, through the `notifications` object, which has a `webhook_url` field and a `secret` field. Both values in the example are placeholders, and the secret reads `"replace-me"`.

Whichever route is taken, the last two steps are the same. The caller inspects `/jobs/{jobId}/files` and then ingests the transcript outputs.